**Unknown fields in an Inference hooks verdict body**

Unknown fields are ignored when Anthropic parses a verdict, so an AI security server may return more than `action`, `deny_reason` and `reference_id`. Below, `scanner_version` is a field of the server's own invention:

```json
{
  "action": "allow",
  "scanner_version": "7"
}
```

The richer object still has to fit the transport rules of Inference hooks, which only Claude Enterprise organizations can use. The body must be uncompressed, Anthropic reads at most 64 KiB of it, redirects are not followed, and cookies are ignored.